**Q: Thinking settings are request parameters, not prompt text, so switching thinking mode between Claude calls can't affect the prompt cache. Correct?**

A: Not correct. On the Claude Messages API, the thinking configuration gets rendered into the prompt itself. That configuration consists of the mode and, in extended mode, the `budget_tokens` value. Alter either one and the cached message blocks are always invalidated.

Whether the damage goes further is model-specific. On models that render the configuration ahead of the tool definitions and system prompt, the tools and system caches are invalidated as well. To preserve cache hits through a conversation, send the same thinking mode and, in extended mode, the same `budget_tokens` on every turn.